Repricing at a bicycle shop is meant to pass through the owner: the agent updates the price list only after he approves, and it also emails customers about sales. He leaves an approval unanswered over lunch, expecting everything to stand still, and returns to find the sale email already sent.

His agent runs on Claude Managed Agents (beta) with async tools, which let it keep working while tool calls are open. A call that waits on the client holds that call alone; the agent's other work goes on. An approval on the price update is therefore no guarantee about a separate email call.

The shop's client must handle every custom tool that the agent has and every call that can need confirmation, meaning any tool call event whose `evaluated_permission` is `ask`. Those get a review and a `user.tool_confirmation` event.